**Q: Our organization's account is still on Legacy ZDR. Can we just point our requests at `claude-fable-5-2` like any other new model?**

Not without Anthropic's express authorization. Claude Fable 5.2 requires 30-day data retention, so it isn't available under legacy zero data retention, the arrangement abbreviated as Legacy ZDR. The single exception is when Anthropic has expressly authorized it. Being on Legacy ZDR doesn't carry that authorization with it, so settle this question before you plan work around the model. Anthropic's page on model-specific data retention requirements is the place to read the details for Claude Fable 5.2.